**Showing the first tool result in an MCP App's UI**

When a host such as Claude calls a tool that has an MCP App attached (an interactive UI for a Model Context Protocol server), it renders the UI and passes the tool's result to it. To display that pushed result, the UI's TypeScript code assigns a handler function to the `ontoolresult` callback of its `App` instance. The handler below pulls the text out of `result.content` and writes it into a page element.

```typescript
import { App } from "@modelcontextprotocol/ext-apps";

const serverTimeEl = document.getElementById("server-time")!;
const app = new App({ name: "Get Time App", version: "1.0.0" });
app.connect();

app.ontoolresult = (result) => {
  const time = result.content?.find((c) => c.type === "text")?.text;
  serverTimeEl.textContent = time ?? "[ERROR]";
};
```